"5-hour limit resets [time] - continuing with usage credits" and "Now using credits. Your plan limit resets [day] at [time]" are the messages Claude shows when a user on a paid plan reaches a plan limit with usage credits enabled. They replace the limit-reached error that users without credits see. Both indicate that requests are now running on usage credits at pay-as-you-go pricing, and both state when the plan limit resets.